Substrate Claim Status, a healthcare plugin in the Claude marketplace, handles a claim inquiry in three ways, according to its listing. It routes each inquiry to the appropriate payer, meaning the party responsible for paying the claim. When needed, it requests payer-specific matching information. It then returns concise normalized results, which the listing says are for authorized revenue-cycle teams. A Substrate account is required to use the plugin.